# Questions about controlling the reach of a Claude chat artifact

These answers apply to legacy Claude artifacts, which are made in a chat and are either published (Free, Pro, Max, and Ultra plans) or shared with "Share & copy link" (Team and Enterprise plans).

**How do I decide which websites can show my published artifact?**
After publishing, click "Get embed code" to obtain code for pasting into another website. The Allowed domains field holds the sites that can embed the artifact. Enter them separated by commas.

**How do I cut off access to a published artifact?**
Click "Unpublish," which revokes access.

**Can I unpublish for a week and then publish again?**
No. Once an artifact is unpublished, publishing it again isn't possible. To share it at a later date, you have to create a new artifact.

**What happens to saved data when I unpublish?**
Unpublishing permanently deletes any personal and shared storage data that the artifact used. A shared tracker that kept its items in storage would lose them.

**Does upgrading to Team switch off links I published earlier?**
It doesn't. A chat artifact published before the upgrade to a Team plan keeps a working public link afterward, so the upgrade is not a way to retire it.

**How do I stop sharing a chat artifact on Team or Enterprise?**
The action there is called "Unshare." Click "Share" in the artifact's upper right corner, then click "Unshare" in the Artifact shared modal.